The database behind a TV fan wiki records each episode script's length in characters and words, never in tokens. A developer wants to know whether a whole series, 620,000 words, fits in one request to Claude Fable 5 for a continuity check.

Claude Fable 5's context window is 1M tokens. On the current tokenizer (the component that splits text into tokens), introduced with Claude Opus 4.7, that is roughly 555k words or 2.5M Unicode characters. The 620,000-word series is over that estimate and needs to be divided.

A figure of about 750k words per 1M tokens would have suggested that it fits, but that number describes models from before the current tokenizer. Another rough conversion, 200k tokens to about 150k words, matches that older ratio. All of these are approximations, so the developer leaves a margin.